A librarian is having Claude complete a library card application that has working input boxes. She would like to look over the planned answers first and asks where they are written down and how to read them.

Under the pdf skill in Anthropic's anthropics/skills repository, the answers for a fillable PDF go into a file named `field_values.json`. Each entry has four properties: `field_id`, `description`, `page` and `value`. The skill's FORMS.md shows this example entry:

```
{
  "field_id": "last_name",
  "description": "The user's last name",
  "page": 1,
  "value": "Simpson"
}
```

Two properties have matching rules. The `field_id` must match the ID reported by `extract_form_field_info.py`, the script that lists the PDF's fields in field_info.json. The `page` must match the page value for that field in field_info.json. The `description` says what the field is for, and `value` is what gets entered.